**Two MCP servers, one authorization server: which gets the token?**

Gideon's company runs a billing MCP server and a reporting MCP server behind one authorization server, which currently issues tokens that work on both. With Enterprise Managed Auth, available on Claude Team and Enterprise plans, the token is narrower. Claude's request carries a signed identity assertion and can include a `resource` parameter:

```http
grant_type=urn:ietf:params:oauth:grant-type:jwt-bearer
&assertion=eyJhbGciOi...
&client_id=your-registered-client-id
&scope=read%20write
&resource=https://mcp.example.com
```

Once the Resource check passes, Gideon issues the access token only for the server in that parameter, here `https://mcp.example.com`. This holds even when the assertion's `resource` claim lists several servers. Without a parameter, he issues it for a server the claim names. A request that has neither the parameter nor the claim passes the Resource check, so he doesn't reject it on that ground.